A tie in a Claude prompt ablation is metric-relative: it holds for the metric on which it was observed and not necessarily for others. One measured two-cell ablation compared a cleaned prompt opener with the same opener plus a forced-reasoning ritual. The two cells tied exactly on the held quality gate, yet the partial-credit diagnostic moved. Reporting "tied" should therefore come with the name of the metric that tied.